**Why a federated token may be shorter-lived than configured**

An access token minted by a Claude API federation rule is capped at the smaller of the configured lifetime and twice the remaining assertion validity, with that cap never falling below 60 seconds. Configured at 3600 seconds with 300 seconds of assertion validity left, the cap is 600 seconds; with 20 seconds left, it is 60. The configured lifetime accepts 60 to 86400 seconds and is changed through the `token_lifetime_seconds` parameter of Update Federation Rule.